# How to weigh authorship signals in a Claude Tag transcript

Claude Tag sessions come back from the Compliance API's remote session endpoints, which are available to Claude Enterprise organizations. A Compliance Access Key with the `read:compliance_user_data` scope fetches the messages:

```bash
curl --fail-with-body -sS \
  "https://api.anthropic.com/v1/compliance/apps/sessions/remote/$SESSION_ID/messages" \
  -H "x-api-key: $ANTHROPIC_COMPLIANCE_ACCESS_KEY" \
  -H "anthropic-version: 2026-10-21"
```

Work through each message whose `role` is `user` in this order.

**Step 1: look for `delivery`.** Other Claude sessions and other bots' Slack posts can put messages into a session outside a person's turn. Most of those carry a `delivery` object, which states how the message arrived and names the sender where one was recorded.

**Step 2: treat a missing `delivery` as inconclusive.** An app can post through a person's Slack account, and that post can show up as a plain `user` message. Claude's answers from that person's own session can appear the same way.

**Step 3: note any XML-style tags in the `text` blocks.** Some text that Anthropic adds for Claude sits between tags. A `<system-note>` contains a note for Claude, such as how to handle the message or what changed in the session. A `<session-context nonce="...">` contains instructions and context for the session, such as a project's instructions and memory.

**Step 4: read what is between the tags anyway.** A person can type either tag, so its presence does not establish that Anthropic wrote the contents. An empty pair such as `<system-note></system-note>` is ambiguous too. The transcript can leave out some or all of the text that Anthropic placed between tags, keeping the tags and setting no field to flag it, yet an empty pair does not prove that anything was removed.